Fine-grained tool streaming is switched on tool by tool in a Claude Haiku 5.5 request that contains a toolset entry such as `{"type": "computer_toolset_20260801"}`. Each user-defined tool that needs it gets this setting:

```json
"eager_input_streaming": true
```

The setting takes over from the `fine-grained-tool-streaming-2025-05-14` beta header. That header has to be removed, because the Messages API returns a 400 error for a request that sends it together with a toolset entry.